**I uploaded a draft logo to our live Linked billing app just to see it, and I never clicked Save changes. It's still unsaved, right? We have invoiced billing.**

It's already saved. On a live Linked billing app owned by an organization with invoiced billing, uploading a logo saves the change at that moment, and removing a logo does the same. Neither action waits for **Save changes**, and no confirmation, domain check or Anthropic review comes after it.

To fix it, upload the logo you want or remove the draft, knowing that this also saves immediately. The behavior applies where Anthropic invoices the organization for API usage and the organization buys no prepaid credits. Linked billing is a Claude Platform OAuth feature and is in beta.